**After a reorg we're moving a lot of chats into projects and updating tags. Will last quarter's cost reports shift?**

Mostly no. In a Usage and Cost Analytics API report with chat and session tags, earlier usage keeps the tag value it had. Changing a tag later doesn't reassign it, and neither does moving a chat or session into or out of a claude.ai project.

There is one exception that matters for your plan: some older usage is treated differently after a move, so its value isn't covered by that rule. Since you're moving chats, allow for that when comparing past totals. These reports are in beta for eligible Claude Enterprise organizations.